`client.beta().agents().archive(agent.id())` archives a Claude Managed Agents agent from the Java SDK. The method belongs to the beta namespace and takes the agent's ID. It returns an object whose `archivedAt()` accessor yields an `Optional`, so the value has to be unwrapped, for example with `orElseThrow()`. Here `agent` is an agent created earlier.

```java
var archived = client.beta().agents().archive(agent.id());
System.out.println("Archived at: " + archived.archivedAt().orElseThrow());
```